An `open` value in `status.type` a full day after your team wrote its response file calls for a check of that file. The field is in the Safety Case file, Anthropic's investigation request in Enterprise Frontier Safeguards (beta). Anthropic sends no word when a response is invalid, so compare yours with the validity rules, then replace it. Among those rules, the ID in the file name matches `case_id`, no unlisted field appears, the JSON is at most 256 kB with no byte order mark, and the file uses the bucket's default encryption.